**The tail end of my cost chart from the Claude Enterprise Analytics API falls off sharply. I only send `starting_at`. Did usage really drop?**

Possibly not. When a cost or usage request omits `ending_at`, it defaults to the earlier of the current time and 31 days after `starting_at`. For a start date five days ago, the range ends now. For a start of March 1 requested in May, it ends on April 1.

A range that ends now can run past `data_refreshed_at`, a timestamp included in cost and usage responses. Data after that time is incomplete, which can look like a drop. Compare your chart's final points with `data_refreshed_at` and mark anything later as partial. Data before the timestamp might be incomplete too, so earlier points can still change.